**I've always trimmed chats by deleting old messages in my own code. Is that still fine on Claude Fable 5.2?**

Changing earlier messages in harness code is the pattern to reconsider. Claude Fable 5.2 uses preserved thinking: when an earlier part of the history changes between requests, the thinking blocks after that point become invalid, and the Messages API rejects the request by default.

Two approaches shorten the history without triggering that error. One is context editing. The other is compaction, which condenses the history into a summary, with a condition attached: it must keep no earlier turns after the summary. If your compaction setup retains earlier turns following the summary, it doesn't meet that condition.